A bootcamp graduate adding alerts to his first fitness app is unsure what comes first: the code, the keys or the testing. The OneSignal plugin for Claude Code settles the order for him. It includes three skills, and they run in sequence: setup, credentials and verify. Setup installs the OneSignal SDK and adds a debug-only verification helper. Credentials follows, walking him through console steps such as those for Apple APNs keys and Firebase Cloud Messaging, and uploading the keys it can. Verify comes last and confirms on OneSignal's side that a message was actually delivered. He does not have to choose among them by name. After installing the plugin, he describes what he wants and Claude picks the right skill.